A "kept" status, in a measured latency search that weighs changes to a Claude API workload on an eval, records that a change did its job on that workload. For most changes the job is a shorter wait on the chosen metric. For a change that is a limit, the test is that quality held, and the record includes how many tasks the limit ended and the new worst case. The status also notes any cost in quality or money, and a kept change with such a cost is a "trade".